**Moving or refiltering an MCP webhook subscription**

A client that wants its MCP webhook events sent to a new URL, or wants a different event or arguments, can't edit the existing subscription in place. Subscribing with changed values addresses a separate subscription. The rule avoids an upstream listener staying bound to old values after an in-place change. Under SEP-3415, the MCP Events Extension proposal created 2026-10-05, the client removes the old one with `events/unsubscribe` and creates the replacement with `events/subscribe`, since `principal`, `delivery.url`, `name` and `arguments` make up an immutable subscription key.